**Is there a way to let Claude work with the data we keep in Microsoft Dataverse? I'm new to this and not sure what to look for.**

Yes. The claude.com marketplace lists a connector named Microsoft Dataverse, and its purpose is to connect AI assistants such as Claude to Microsoft Dataverse. Once connected, the assistant can query, create, update, delete, and search data held in Dataverse. The listing's short tagline reads "Query, create, update, and search your Dataverse data," and the page has an "Add to Claude" button. Deleting appears in the longer description even though the tagline omits it, so the Microsoft Dataverse connector covers changing and removing data as well as reading it.